An auto-disabled endpoint in Claude Managed Agents is a webhook URL that Anthropic has stopped sending events to after one of three triggers: a `3xx` response, a URL resolving to a non-public IP, or continuous failure over a sustained period. All three cases can be reversed from the Console. Turning the endpoint back on restores future deliveries only, because events emitted during the disabled period are not replayed. To recover what changed in that interval, list or fetch the affected sessions, vaults or other resources.